Bubble, the no-code app development platform, saw user satisfaction with AI-driven edit requests increase by approximately 30% after it switched to Claude from its previous model provider. Positive feedback rates climbed from roughly 70% to 90%. Anthropic's Bubble case study names two contributors: latency improvements, and better component and UI generation quality.